A table, a pasted CSV or sample data can each feed a dashboard. Sales figures in an orders table become a monthly view of revenue trend, top products and regional breakdown. Pasted support tickets become volume by priority, response time trends and resolution rates. Sample data fills a SaaS executive template covering MRR (monthly recurring revenue), churn, new customers and NPS (Net Promoter Score). These three cases are the example requests for `/build-dashboard`, a command in the data plugin of Anthropic's knowledge-work-plugins repository. The sample-data one reads:

```
/build-dashboard Create a template executive dashboard for a SaaS company showing MRR, churn, new customers, and NPS. Use sample data.
```